At a property firm, a product manager tries the internal app for live video walkthroughs and sees something odd at startup: the screen displays text reporting success, yet the app treats it as a failure. He sends a screenshot to the developer.

The app uses the Zoom Video SDK in Flutter. The Zoom plugin for Claude, in Anthropic's knowledge-work-plugins repository, describes this symptom in its Flutter troubleshooting guide under SDK initialization failures: the UI shows contradictory status, for example success text treated as failure.

The guide's fix is to normalize success checks against both the SDK constants and the returned success strings. For the developer, that means finding where the app decides whether initialization succeeded and making that check recognize both forms, since a check that compares against only one of them can misread a success given in the other.